# Briefing: Decisions That modernize-verify Leaves to a Person

The `/code-modernization:modernize-verify` command in the Code Modernization plugin gives each modernized module a verdict of PROVEN, PARTLY PROVEN or NOT PROVEN, computed by a script and written as a proof pack. Several matters are reserved for people, and the command tells Claude how to surface each one.

**Open questions and exit criteria.** The pack lists the brief's unticked §7 questions and exit criteria. A person decides them, so Claude never ticks one. The pack also confirms on its own that `legacy/` is untouched, comparing file times against `PREFLIGHT.md` and running no version-control tool.

**Deliberate deviations.** To design fresh inputs (ones development did not use) for a rewrite, Claude reads `cases.json`, `BUSINESS_RULES.md` and the deliberate deviations in the notes. An input that lands on such a deviation produces a difference for a person to approve; it is not a defect. An uplift has no rules or cases, so Claude reads `DELTA_CATALOG.md` there, and a library input is one call with one argument set, saved as one output per call or per site.

**Missing files and refused inputs.** When one side legitimately writes no file, Claude saves an empty one, which lets a person approve the difference. When the legacy rejects an input, Claude runs its loader by hand to learn why, drops the input, and gives the reason in the `leftOut` list. Re-runs add new inputs while keeping `fresh-cases.json` and any `approvedDifference` a person entered.

**The verdict.** Claude shows the user the verdict per module, the reasons word for word, the P0 rule table for a rewrite, any folder listed as test tooling (not judged), what the proof does not prove, and the blank sign-off block. It may not soften a reason or change a verdict. If it thinks a rule is wrong, it says so and leaves the file as it is.